Priya leads learning and development at a retailer on a Claude Enterprise plan. She wants to ask staff how Claude helps them and read the answers herself, but she is not an admin and dislikes routing every request through IT.

Surveys in Claude, the short in-product questionnaires found under Analytics > Surveys, are open to more people than administrators alone. Primary Owners, Owners, and Admins can create and view them. So can any user on a custom role that grants Analytics view access. That last route fits Priya: once she holds a custom role with Analytics view access, she can both build surveys and look at their results without becoming an Admin.

Surveys are a beta feature for Enterprise plans, and organizations that use customer-managed encryption keys (CMEK) can't use them while the beta continues.